**Q: I'm in London and assumed that once the other side discloses a document, we can put it in a chronology for a different claim. Does Anthropic's litigation-legal chronology skill agree?**

No. According to that skill, in the claude-for-legal repository, documents obtained through disclosure in England and Wales are subject to the implied undertaking under CPR 31.22. They may be used only for the purpose of the proceedings in which they were disclosed. The skill lists three exceptions: the court grants permission, the disclosing party consents, or the document has been read in open court. It states that using the documents for a different matter, a different claim or a commercial purpose without permission is a contempt, so your plan would need to fall within one of those exceptions.